A pipeline log that shows a plan for Claude API resources and then ends on the line below means the `ant` CLI's `ant apply` command found no terminal to ask for approval:

```text
cannot ask for confirmation without a terminal; re-run with --yes to apply, or --dry-run to see the plan only
```

The run halted after printing what it intended to do. The message names two ways forward. A job that only needs to display the plan uses `--dry-run`. A job that is meant to create or update resources needs `--yes`, the flag that applies without a confirmation prompt and is required whenever a terminal is absent.